Platform administrator Oluwaseun is about to roll out a plugin called `qa-kit` to several teams that use Claude Code. It includes a procedure named `review`, and some repositories already have their own `review`. He drafts a message asking teams to delete theirs before the rollout.

That message can stay unsent. Both procedures are skills, folders containing a `SKILL.md` file, and Claude Code namespaces plugin skills as `/plugin-name:skill-name`. When a plugin skill shares a name with a skill in a non-plugin location (enterprise, personal, project, nested, or an added directory), both load.

```text
<plugin>/skills/review/SKILL.md     ->  /qa-kit:review
.claude/skills/review/SKILL.md      ->  /review
```

The plugin's skill is available wherever the plugin is enabled, and each team's project skill keeps loading beside it.